**Headers on the Managed Agents Stream Events endpoint**

`anthropic-version`, `anthropic-beta` and `anthropic-workspace-id` are the three optional headers accepted by Stream Events, the beta Claude API endpoint that streams the events of a Managed Agents session.

```
GET /v1/sessions/{session_id}/events/stream
```

Both `anthropic-version` and `anthropic-workspace-id` take a string. The `anthropic-beta` header has a different shape: it holds an array of `AnthropicBeta` values. All three are marked optional for this endpoint.